A postdoc has borrowed cell type labels from an atlas for his tumor samples. His supervisor asks to see atlas cells and tumor cells in one picture, but they sit in two separate data objects.

The scvi-tools label transfer guide in Anthropic's bio-research plugin shows how to combine them after scANVI label transfer. scANVI embeds the annotated reference and the unannotated query in a shared space. Each AnnData object gets an `obs["dataset"]` tag so its origin stays visible, and each model's latent representation is stored under the same key, `obsm["X_scANVI"]`. The two objects are then merged:

```python
adata_ref.obs["dataset"] = "reference"
adata_query.obs["dataset"] = "query"

adata_ref.obsm["X_scANVI"] = scanvi_ref.get_latent_representation()
adata_query.obsm["X_scANVI"] = scanvi_query.get_latent_representation()

adata_combined = sc.concat([adata_ref, adata_query])
```

Here `sc` is scanpy, and `adata_combined` is the object from which the joint UMAP is computed.